**What Claude's Research feature delivers**

Research in Claude produces a thorough report with source citations. It builds that report by searching across the user's tools and the web, and it is intended for questions that need in-depth analysis. A student investigating target roles and companies for a career plan would enable Research from the (+) menu in the chat bar and receive a detailed write-up that cites where its information came from.